A single piece of MicroPython, such as a listing of `/flash`, can be run once on a Cardputer-Adv through its REPL, the interactive interpreter prompt. Anthropic's cwc-makers plugin documents the method in its `cardputer-buddy` skill: pass the code with `--script` and the device's port with `--port`.

```bash
python3 buddy/scripts/repl_run.py --port <PORT> --script "import os; print(os.listdir('/flash'))"
```

This one-shot execution is the job of `repl_run.py`, a dev loop tool stored in `buddy/scripts/`.